**There's a "Set quiet hours and breaks" link on my Claude monthly recap. Is that a different feature from the one in settings?**

That link is for the same controls. In Claude's older Settings layout, break reminders (a nudge after a set amount of daily time with Claude) and quiet hours (light friction during windows you set aside) also appear as a "Set quiet hours and breaks" link on the monthly recap, which is at Settings > Reflect. Their own page in that older layout is Settings > Time and focus, and otherwise it is Settings > Wellbeing. Despite the link, the controls work independently of the recap. They are in beta on Free, Pro, Max, and Ultra plans.